**Go SDK: tool runner or hand-written loop**

*Asked by a backend developer:* Our team assumed that letting Claude call functions from Go means we send a request, run the tool, send the result back and repeat, all in our own code. Is that still the preferred way?

*Answer:* The recommended choice in the Anthropic Go SDK is now `BetaToolRunner`, which drives that tool use conversation loop automatically. It is in beta. You build its tools with the `toolrunner` package, imported next to the main SDK package:

```go
import (
    "github.com/anthropics/anthropic-sdk-go/v2"
    "github.com/anthropics/anthropic-sdk-go/v2/toolrunner"
)
```

A manual loop remains the right fit when a person must approve a tool call before it runs, or when you need custom logging or conditional execution. Otherwise, let the runner handle the back-and-forth.